A team's GitHub Actions workflows can use the Claude API without any stored secret: each run exchanges its OIDC token for a short-lived access token and acts as a service account in the team's workspace. In the Anthropic Terraform provider, `anthropic_workspace` creates the workspace and `anthropic_service_account` creates the identity. `anthropic_workspace_service_account` joins them through `workspace_id` and `service_account_id`, with `workspace_role = "workspace_developer"`. GitHub is registered by `anthropic_federation_issuer`, using `issuer_url = "https://token.actions.githubusercontent.com"` and signing keys found through OIDC discovery. Finally, `anthropic_federation_rule` says which runs qualify.